LinkSquares is a plugin for Claude, listed on the Claude marketplace at claude.com/marketplace/plugins/linksquares. Its listing summarizes it with the line "Automate legal intake and contract intelligence" and names three things a user can do with it directly from Claude: create agreements, manage legal requests, and search their contract data. The listing page carries an "Add to Claude" link for adding the plugin.